**What `Edit(/legacy/**)` matches**

`Edit(/legacy/**)` is the deny rule that the Code Modernization plugin's README recommends for guarding legacy code. The README explains that file writes are matched through the `Edit` permission rule, so this one entry covers the `Write` tool as well. A `Write(path)` rule is never consulted. The leading `/` in the pattern anchors the rule at the workspace root.